Anthropic's Models API is how a program asks the Claude API about model capabilities and token limits. Its List Models endpoint, the `models/list` method, covers every available model, and each entry in the response carries these three items:

- `max_input_tokens`
- `max_tokens`
- a `capabilities` object

The API reference gives the endpoint's parameters and its full response.